**The Claude Console top bar**

The top bar is a new element of the Claude Console, added as part of its new navigation. It holds three things: search, docs and the user's credit balance. Anthropic's changelog introduced it together with a reworked sidebar, which groups Console pages into sections such as Messages and Agents.